**A reusable pattern for data transformation skills**

Teams that need to convert data between formats, or to check data against their organization's own standards, can adapt a pattern from a lab-data skill in Anthropic's anthropics/knowledge-work-plugins repository. That adaptability is the skill's own claim about itself. It was written to show skills helping with data engineering work, including schema transformations done automatically, the parsing of instrument outputs and the generation of production-ready code. This self-described example skill is `instrument-data-to-allotrope`, in the bio-research plugin.